# How to port an `@tool` function to Claude Managed Agents (Python)

The Claude Agent SDK dispatches functions marked with `@tool` (TypeScript: `tool()`) for you. In Claude Managed Agents, which is in beta (`managed-agents-2026-04-01`), such a function becomes a custom tool: the agent holds its declaration, and your own process still executes the code.

**Step 1: declare the tool.** Add an entry to the agent's `tools` list with `type` set to `"custom"`, plus a `name`, a `description` and a JSON Schema under `input_schema`.

```python
agent = client.beta.agents.create(
    name="weather-agent",
    model="claude-opus-5-6",
    system="You are a concise weather assistant.",
    tools=[
        {
            "type": "custom",
            "name": "get_weather",
            "description": "Get the current weather for a city.",
            "input_schema": {
                "type": "object",
                "properties": {"city": {"type": "string"}},
                "required": ["city"],
            },
        }
    ],
)
```

**Step 2: keep the function in your code**, without the SDK decorator.

```python
def get_weather(city: str) -> str:
    return f"{city}: 18°C, clear"
```

**Step 3: answer each call.** While iterating a session's event stream, watch for `agent.custom_tool_use`. Pass the event's `input` to your function, then return the output in a `user.custom_tool_result` event.

```python
if event.type == "agent.custom_tool_use":
    result = get_weather(**event.input)
    client.beta.sessions.events.send(
        session.id,
        events=[
            {
                "type": "user.custom_tool_result",
                "custom_tool_use_id": event.id,
                "content": [{"type": "text", "text": result}],
            }
        ],
    )
```

The `custom_tool_use_id` field carries the `id` of the `agent.custom_tool_use` event being answered. Steps 1 and 3 together replace what the decorator and the SDK's automatic dispatch used to do. Here `client` is an `Anthropic()` instance and `session` comes from `client.beta.sessions.create(...)`.